A people analytics specialist wants to see Workday data as a chart in Claude, and she would like the result to look as though it belongs with Workday instead of appearing in a different style each time.

The Sana from Workday plugin includes a skill for this, named `using-workday-design`. Its description in the Claude marketplace calls it "The shared look-and-feel for rendering Workday data as a page."

The trigger for loading it is the kind of output. It is meant to be loaded whenever a Sana skill produces a visual artifact, and the description gives three examples: a snapshot page, a card, or a chart. The stated purpose is that the result reads as Workday's own. Her chart is one of those three cases, so `using-workday-design` is the skill to be loaded when a Sana skill produces it.